"When a call doesn't match" and "Streaming strict tool calls" are two parts of the Claude API's Strict tool use guide, which covers tools marked `strict: true`. Both describe only models later than Claude 5.5, so they don't describe Claude Mythos Preview or models numbered 5.5 or lower. The warning there about when to run tool calls is different and applies to all models.